**Rate limit on grant signing**

Grant signing for workload authorization grants, a beta feature of Claude Managed Agents, is limited by Anthropic per organization and per minute. Each grant is a short-lived JWT that Anthropic exchanges for an access token to an MCP server. Once an organization goes over the limit, the calls that need a new access token fail until the next minute.